Before a planning meeting, Hana, a product manager at a software company, is collecting cases where an AI feature was followed by a visible change in how many people joined a product. Her colleagues have asked for a figure and for who reported it.

She can cite the Code with Claude session "Designing multi-agent systems: when to split, when to sandbox, what to ship". It concerns a feature where a user connects a GitHub repo or pastes a URL and receives a fully branded documentation site generated by Claude, built on a multi-agent architecture. The session's description reports the outcome in one sentence: "Signups doubled since shipping."

In her notes, Hana should attribute the number to that session description and keep its framing: at the time the description was written, signups had doubled since the documentation-generation feature shipped.